**Troubleshooting: a Claude Code watch on GitLab, Bitbucket, or Azure DevOps misses checks or comments**

In Claude Code, `/ship` opens a pull request or merge request and `/steward` follows one that is already open. Claude's continuing work on that request is called a watch. Four groups of messages show that Claude can't see a check or a comment, either when `/ship` starts or during the watch. Whenever you retype `/steward`, repeat the arguments you gave it before.

**Symptom: `rejected your token`, `rejected your sign-in`, `refused access to this repository`, `refused git's saved`, or `refused your saved sign-in`.** Replace your saved token. The steps appear under the message, and typing `/steward` also produces them. Afterward, retype whichever `/ship` or `/steward` command first printed the message.

**Symptom: `Watch its comments yourself`.** Type `/steward` again in a terminal. A token that lacks a scope is one cause on bitbucket.org, so paste a new token if you're asked for one.

**Symptom: `Claude can't see checks or comments on`.** The host's web API was unusable for Claude Code when the watch started. Type `/ship terms`. If it gives a cause, fix that cause and type `/steward` again. On a host of another kind, such as Gitea, watch checks and comments yourself.

**Symptom: `Claude Code found no open`.** The branch must have exactly one open merge request or pull request, opened by the account that your saved token belongs to, and not from a fork. If yours targets another branch, type these two commands in order, with that branch's name:

```
/ship stop
/steward origin/<branch>
```

Otherwise, open a request into the branch that the message names, or close the extra ones.